Porting Bundle code between SDK languages means checking how each language names the two repository lists. In the Claude Tag API (a beta for Claude Enterprise organizations only), a Bundle has one list for write access and another for read-only access. Repositories with read-only access are found under `readOnlyRepositories` in Java and PHP, under `ReadOnlyRepositories` in C# and Go, and otherwise under `read_only_repositories`. Those with write access are found under `Repositories` in C# and Go, and otherwise under `repositories`.